People who already have an account with an app should check how it was made before using their Claude account to sign in, a feature in beta. One created through Claude reopens with "Continue with Claude." One that shares the Claude account's email may open directly, or the app may ask for a single login to it; that choice belongs to the app. One under another email risks a duplicate that only the app's team can be asked about, since Anthropic can't merge accounts. To avoid that, select "Use a different login."